After months of service, the saved notes of a property-management agent built on Claude Managed Agents have become a mess. The same plumber appears three times, and an old gate code sits beside the new one. The developer has been tidying entries by hand on Fridays.

Dreams are built for this cleanup. A dream reads an existing memory store together with transcripts of past sessions, and it produces a reorganized output memory store. In that output, duplicates are merged, stale entries are replaced, and new insights are surfaced.

Dreams became available for Claude Managed Agents as a research preview on May 6, 2026. To try them, the developer requests access at https://claude.com/form/claude-managed-agents. The dream endpoints are gated by their own beta header, which the requests must include:

```
dreaming-2026-04-21
```